"Did the playlist-notes agent launch every night this month?" asks the manager of a community radio station. The developer wants a quick terminal answer with one line per night.

The agent runs from a scheduled deployment in Claude Managed Agents, a beta feature whose header, `managed-agents-2026-04-01`, the SDK sets automatically for these calls. Every trigger attempt writes a deployment run record, whether it succeeded or failed, and the Python SDK can loop over all of them:

```python
for run in client.beta.deployment_runs.list(deployment_id=deployment.id):
    print(run.created_at, run.session_id or run.error.type)
```

Each line begins with the run's creation time. A successful run carries the ID of the session it created, so `run.session_id` is printed. On a failed run `session_id` is null, so the `or` falls through to `run.error.type`, a value such as `vault_not_found_error` that tells why session creation was rejected.